SEP-986 (created 2025-07-16, Final status) defines the character set for Model Context Protocol (MCP) tool names. It allows:

- uppercase and lowercase ASCII letters (A-Z, a-z)
- digits (0-9)
- underscore (`_`)
- dash (`-`)
- dot (`.`)
- forward slash (`/`)

A name such as `user-profile/update` uses only characters from this list. The proposal is kept as a historical record, so the current MCP specification is the authority on which characters are allowed now.